# Glossary: four features that change a Claude token price

Each Claude model has a base price per million tokens (MTok) for input and output. Four Claude Platform features adjust that price.

**Prompt caching.** A way to avoid reprocessing the same material on every call. A large system prompt, a document or a conversation history is processed once and reused by later requests, which lowers both cost and latency. Two operations are billed, each as a multiple of the model's base input price: the *cache write*, when content is first stored, and the *cache read* or *hit*, when a later request retrieves it. The price of a read differs by model.

**Batch API.** Asynchronous processing for large volumes of requests. Input and output tokens are both discounted by 50 percent.

**Fast mode.** A premium-priced option that raises output speed, up to 2.5x more output tokens per second. Its prices hold across the whole context window, so a request above 200k input tokens pays the same fast mode rate. It cannot be used with the Batch API.

**Data residency.** The `inference_geo` parameter controls where inference runs on Claude 4.6 and later models. The default, `"global"`, is billed at standard prices. The value `"us"` requests US-only inference and, on the first-party Claude API, multiplies input, output, cache write and cache read prices by 1.1. On Claude Haiku 5.5, which charges more for prompts over 100,000 tokens, the 1.1x also applies to those higher prices.

**Stacking.** The caching multipliers combine with other modifiers. A cached request sent through the Batch API gets the cache multiplier and the batch discount, and a cached request with US-only inference carries the cache multiplier and the 1.1x.